# Worked Example: A Large MCP Server With a Home-Grown Grouping Feature

Consider a maintainer whose Model Context Protocol (MCP) server exposes a long list of tools. She has built her own way of grouping them, but clients make little use of it. She has two wishes: a grouping approach that clients can work with, and a better way for people to discover her server.

**The grouping wish.** Her situation is one that the MCP Progressive Disclosure Working Group (WG) describes directly: different servers implement similar features, and the lack of standardization limits how effectively clients can use them. Since it may be too early to choose one canonical pattern, the WG supports reference extensions for several organization strategies, such as grouping, tool-search and code-mode. She can compare her design with those strategies without expecting a single mandated answer.

She is also someone the WG wants to hear from. One of its goals is to invite feedback from developers and maintainers of large MCP servers and clients, so that they move from bespoke implementations toward standardized extensions.

**Where she posts.** She writes up her experience in GitHub Discussions on `modelcontextprotocol/progressive-disclosure-wg`, because the WG favors that venue over long Discord threads. To catch up first, she reads the meeting notes from synchronous calls, which are uploaded to the same place.

**The discovery wish.** This half goes elsewhere. Organizing MCP servers themselves is beyond the Progressive Disclosure WG's scope. The Registry WG owns server discovery and registry schema decisions, with skill-distribution requirements supplied by the Skills Over MCP WG.